A developer building a language-tutoring app notices odd entries in the shared memory that her agents use. She wants to know which sessions had it attached, and so far she has been opening sessions one by one to read their resource lists.

List Sessions (`GET /v1/sessions`) in the Claude API's Managed Agents beta answers this with a single filter. Each session carries `resources`, a list of attached items such as files or GitHub repositories. The optional string query parameter `memory_store_id` returns sessions whose resources contain a `memory_store` with that memory store ID.

```bash
curl "https://api.anthropic.com/v1/sessions?memory_store_id=$MEMORY_STORE_ID" \
    -H 'anthropic-version: 2026-10-21' \
    -H 'anthropic-beta: managed-agents-2026-04-01' \
    -H "Authorization: Bearer $ANTHROPIC_API_KEY"
```

The matches come back newest first in `data`. If the session she needs was archived, she must add `include_archived=true` to see it.